**My Claude Code SessionStart hook shows `prompt_cache_likely_expired: true` though I was only away briefly. And is `estimated_cache_write_usd` the full price of my next request?**

Age is only one of two triggers. `prompt_cache_likely_expired` is `true` when the last response is older than the session's prompt cache lifetime, and also when a later compaction replaced the cached conversation.

As for `estimated_cache_write_usd`, it isn't the full price. It estimates, in US dollars, the cost of writing `context_tokens` (the tokens the first request re-sends as its prompt) to the prompt cache on the session's model, and it excludes the response. Both fields need Claude Code v2.1.251 or later, a `source` of `"resume"` or `"fork"`, and a transcript with at least one response from Claude.